**Q: Am I right that the MuleSoft MCP server gives you a single place to look up agents and models as well as APIs?**

That matches how MuleSoft's listing in the Claude marketplace describes it. The feature is called Discover, and it is one of four key features of the MuleSoft MCP (Model Context Protocol) server. With Discover, the listing says, users can search and browse APIs, agents, MCP servers and large language models (LLMs) in one place. It differs from the Scan feature, which the listing describes as automatically surfacing services across platforms such as Apigee and Google Vertex; Discover is the feature for searching and browsing.